Several months of evaluation, covering numerous solutions from different platforms and AI providers, led a Korean home shopping company to a setup with two components. One component supplies the intelligence behind the conversations, and the other takes care of messaging infrastructure, security and delivery mechanisms. In Anthropic's case study of Lotte Homeshopping, the first role belongs to Claude and the second to the messaging platform Sendbird, through which Claude is deployed.